**Watchlists and their constituents in a Claude marketplace plugin**

Two questions about watchlists have a matching tool in a financial data plugin for Claude: which watchlists are available, and what a watchlist's constituents are. The first matches `get_available_watchlists`, and the second matches `get_watchlist_constituents`. No other tool among the plugin's 18 has "watchlist" in its name. The plugin that lists them is Aiera, found in the Claude marketplace.